No sub-feature escapes the rule: agents, sessions and environments, reached through `/v1/agents`, `/v1/sessions` and `/v1/environments`, are all ineligible for HIPAA. These endpoints belong to Claude Managed Agents, the beta feature whose agents can be built visually in the Claude Console and then run from code. The HIPAA ineligibility applies to every Managed Agents sub-feature.